"Agents and workflows" is the last topical section of the Claude Academy course "Building with the Claude API". Its lessons are Agents and workflows, Parallelization workflows, Chaining workflows, Routing workflows, Agents and tools, Environment inspection, and Workflows vs agents. The section ends with the Quiz on Agents and Workflows, a 5-minute quiz that is number 7 of the course's 8. The Final Assessment comes next.